A tech lead named Jonas is told that the data team's service, which his reporting feature relies on, is still weeks away. He would like to wait less, or not at all.

The roadmap-update skill in Anthropic's Product Management plugin poses four questions for reducing a dependency, meaning work that one roadmap item needs from elsewhere. First, can Jonas build a simpler version of the feature that avoids the dependency? Second, can the teams parallelize by using an interface contract or a mock, so that both sides work at the same time? Third, can the work be sequenced differently to move the dependency earlier? Fourth, can his own team absorb the work, which removes the cross-team coordination?

Jonas takes the reporting feature through each question in turn to see which of the four options is open to him.